# Worked example: an overdue invoice becomes a button

This example follows one action through the Actions Specification (v2) of the Claude Agent SDK email-agent demo (TypeScript), in which an action is an operation that the user runs with one click in chat.

**1. The agent proposes the action.** Having found that ACME Corp's invoice is 15 days overdue, the agent writes its reply as `content` and includes `actions` metadata next to it. The format that it is told to use is a JSON object with an `actions` array:

```json
{
  "actions": [
    {
      "templateId": "send_payment_reminder_acme",
      "label": "Send payment reminder to ACME Corp for Invoice #2024-001",
      "params": {
        "invoiceNumber": "INV-2024-001",
        "amount": "$5,000",
        "dueDate": "December 15, 2024",
        "daysPastDue": 15
      },
      "style": "primary"
    }
  ]
}
```

The backend `Session` class handles this metadata, and the system renders the actions as clickable buttons automatically.

**2. The server delivers it.** Action instances (templates that the agent filled with parameters) reach the client over WebSocket as `{ type: "action_instances", actions: ActionInstance[], sessionId: string }`.

**3. The client draws it.** `MessageRenderer`, in `client/components/MessageRenderer.tsx`, shows the message content first. Below it, provided that `message.actions` exists and holds at least one entry, it renders an `ActionButton` for each entry, keyed by `instanceId`.

**4. The user clicks.** The click runs a handler that uses `sendMessage` from `useWebSocket()`:

```typescript
const handleActionExecute = (instanceId: string) => {
  sendMessage({
    type: "execute_action",
    instanceId,
    sessionId: message.sessionId
  });
};
```

**5. The server answers.** The outcome returns as `{ type: "action_result", instanceId: string, result: ActionResult, sessionId: string }`.